**Output reading `sesn_01... enabled`: how to get there in Python**

A session ID starting with `sesn_`, followed by `enabled`, shows that a new Claude Managed Agents (beta) session lets its agent respond while tool calls are open. Given an already created `agent` and `environment`, this Python SDK code produces that output:

```python
session = client.beta.sessions.create(
    agent=agent.id,
    environment_id=environment.id,
    async_tools={"type": "enabled"},
)
print(session.id, session.async_tools.type)
```

The third argument, `async_tools`, turns on the feature known as async tools. Developers in other languages look for `AsyncTools` (C#, Go) or `asyncTools` (Java, PHP).